A security reviewer is handed a Claude Tag gateway adapted from anthropics/claude-tag-wif-gateway-sample and asked a simple question: what stops a stranger from sending a made-up token and getting in?

The sample validates every incoming Claude Tag token on four checks, implemented in `gateway/auth.py` and `gateway/jwks.py`:

- **Signature:** ES256, verified against the published key set (JWKS) of the issuer that the token names.
- **Issuer:** an exact match against the accepted issuers.
- **Audience:** the value the organization registered.
- **Expiry:** the token must not have expired.

A token that fails any of them is rejected with a generic 401.

The reviewer should note that the Claude Tag documentation lists five checks and these are four of them. The fifth is the subject check, a separate step in which the token's subject is mapped to a principal in the operator's system.